Suppose an agent in Claude Managed Agents (beta) starts several dynamic workflow runs to process hundreds of documents, and a dashboard has to keep them apart. The primary thread's stream reports each run's creation (`workflow_run.created`), its three statuses (`workflow_run.status_running`, `workflow_run.status_idle`, `workflow_run.status_ended`), its errors (`workflow_run.error`) and its phase boundaries (`workflow_run.phase_started`, `workflow_run.phase_ended`). The dashboard groups these seven event types by `workflow_run_id`, and it must tolerate a `null` there on `workflow_run.error`, which means that no run came into existence.